Five tools come with the plugin that lets Claude search and extract insights from a user's Plaud recordings. One of them is called `list_files`, and the other four are `get_file`, `get_note`, `get_transcript` and `get_current_user`. This set of tools belongs to the Plaud plugin, whose Claude marketplace listing is found at claude.com/marketplace/plugins/plaud.